**Identity provider or gateway: which one authorizes Claude Desktop users**

Two sign-in modes for an LLM gateway share the same credential kind in Claude Desktop. In one, users sign in through an OIDC identity provider such as Microsoft Entra ID or Okta, and the gateway validates the resulting token. In the other, the gateway plays the role of authorization server itself. Both have `inferenceCredentialKind` set to `interactive`. What separates them is `inferenceGatewayOidc`: including it gives single sign-on through the identity provider, and leaving it out gives the gateway-run mode.